**Halving the bill for quarterly survey analysis**

Every quarter a market-research firm summarizes thousands of open-ended survey answers with Claude Sonnet 5, sending them one by one. The finance lead asks what a run costs and whether it can shrink.

Claude Sonnet 5 charges $2 per million input tokens and $10 per million output tokens. A run with 40 million tokens in and 6 million out works out as follows:

| | Standard | Batch API |
| :-- | :-- | :-- |
| Input | $80 | $40 |
| Output | $60 | $30 |
| Total | $140 | $70 |

The second column reflects the Batch API's 50% discount, which covers both input and output. Submitting the same `claude-sonnet-5` requests as a batch brings the effective rates to $1 and $5 per million tokens. Because an output token costs five times as much as an input token, shorter summaries also trim the total noticeably.